Viktor's company keeps its public projects on github.com and its internal firmware code on its own GitHub server. Claude reads the public projects from Slack without trouble but can't find the firmware repository. At `claude.ai/admin-settings/source-control`, the github.com organization shows **Connected**, so Viktor can't see what's missing.

The firmware code lives on GitHub Enterprise Server (GHE), and the github.com GitHub App install that Claude Tag uses doesn't cover GitHub Enterprise Server repositories. Checking or approving that install therefore won't help with the firmware code. For these repositories, Viktor confirms that the GHE host is registered instead.

The two earlier checks for GitHub trouble in a channel come before this one: look for the repository in the channel's **Claude's access** table, then test in a new thread.